The `qodo-get-rules` skill, part of the Qodo plugin for Claude Code, returns coding rules from Qodo's rules database with a severity level attached. There are three levels: error, warning, and recommendation. They let the user tell which of the returned rules are strict requirements and which ones are advisory.